**Design note: `EagerInputStreaming` on a tool in the Go streaming tool runner**

*Context.* The service uses the Anthropic Go SDK's streaming tool runner, which is in beta, to call Claude and execute tools. The runner is built from two inputs: `tools`, a `[]anthropic.BetaTool`, and `params`, a `BetaMessageNewParams`.

```go
runner := client.Beta.Messages.NewToolRunnerStreaming(tools, anthropic.BetaToolRunnerParams{BetaMessageNewParams: params, MaxIterations: 5})
```

One of the tools needs the `EagerInputStreaming` field set.

*Decision 1: describe the tool a second time in the request.* The field belongs to `BetaToolParam`. The tool stays in the `tools` slice handed to the runner, and a `BetaToolParam` for it is also added to `params.Tools`. That entry carries four things:

- the `EagerInputStreaming` field,
- the tool's `Name()`,
- the tool's `Description()`,
- the tool's `InputSchema()`.

The last three values are taken from the tool's own methods, so the extra entry matches the tool that the runner executes. The tool therefore appears in two places: once in the first argument to `NewToolRunnerStreaming`, and once inside the `params` value wrapped by `anthropic.BetaToolRunnerParams`.

*Decision 2: validate in the handler.* The handler is the Go function that does the tool's work. The runner does not compare a tool's input with that tool's schema. Supplying `InputSchema()` in the `BetaToolParam` does not change that. For the tool with `EagerInputStreaming` set, the handler checks its input before acting on it.

*Consequence.* Reviewers of this tool look for both the matching entry in `params.Tools` and the input check at the start of the handler.